Two teams share responsibility for a farm-equipment dealer's parts-ordering agents. One operates the self-hosted Claude Managed Agents deployment, and the other administers Keycloak. The operators are planning an upgrade and wonder whether the other team needs notice.

They do. Keycloak holds fixed copies of two values from the deployment's workload authorization grants. Each agent's user has an identity provider link whose **User ID** is the grant's `sub`: the issuer URL with `wimse` in place of `https`, then `/issuers/default/agent/` and the agent ID, with a tenant ID replacing `default` if the agent has one. A client profile also limits the `platform` claim to `managed_agents`.

If `sub` changes, grants fail until the administrator updates the links. If `platform` changes, they fail until the profile is updated. The administrator should have the operator report such a change before an upgrade.